**Reference: the nine groups of the privacy-legal practice profile**

When a user runs `/privacy-legal:customize`, a skill in the privacy-legal plugin of anthropics/claude-for-legal, the skill tells Claude to present a map of the team's practice profile. The map is arranged in nine groups, each with a one-line summary of its current value. Claude is then to invite the user to pick a section or to describe the change in their own words.

| Group | Contents |
|---|---|
| Company / who you are | Name, industry, jurisdictions, stage, practice setting, controller vs. processor orientation |
| Risk posture | Conservative, middle or aggressive |
| People | Data protection officer (DPO), privacy team, engineering liaison, outside counsel, escalation chain |
| DPA playbook | Positions on sub-processor notice, deletion, audit, liability, international transfers and SCCs, held both as processor and as controller |
| Privacy policy commitments | What the team's privacy notice has promised, which `/policy-monitor` watches practice against |
| PIA house style | Section order, risk scoring, stakeholder framing, when DPIA triggers apply |
| DSAR process | Verification, statutory timelines per regime, exemption application, template response structure |
| Workflow | Intake path, matter workspaces, policy-monitor sweep cadence |
| Integrations | Document storage, privacy tool and Slack status, with fallbacks |

The abbreviations are standard in privacy practice. A DPA is a data processing agreement, SCCs are standard contractual clauses, a PIA is a privacy impact assessment, a DPIA is a data protection impact assessment, and a DSAR is a data subject access request.

The policy monitor is touched by two groups. What it compares practice against sits under Privacy policy commitments, while how often it sweeps sits under Workflow.